**Code intelligence plugins in Claude Code**

A code intelligence plugin gives Claude, working in Claude Code, two abilities that a code editor already has: live diagnostics and go-to-definition. With diagnostics, Claude catches the type errors and missing imports that its own edits introduce before you run your build. With symbol navigation, Claude finds definitions and references by symbol instead of by text search. These plugins work in terminal sessions; in cloud sessions Claude Code doesn't start plugin language servers.